**`GET /databases/{id}` and data sources**

`GET /databases/{id}` in Notion API version 2025-09-03 returns only the database container: `title`, `description`, `parent`, `is_inline` and `data_sources: [{id, name}]`. It carries no schema, because a database is a container and each of its data sources owns a schema and rows. The notion-api skill in anthropics/claude-tag-plugins says to take the data source ID from `data_sources[].id`. `GET /data_sources/{id}` then gives `title`, `description`, `properties{}`, `parent` (the database) and `database_parent`.